**Renewal commands for the chart-created environment key**

`helm upgrade cma-server` and `kubectl rollout restart` form the renewal pair for the environment key that the self-hosted Claude Managed Agents charts created on Kubernetes. The upgrade stores a new key when the current one expires within 60 days, and the restart makes the dispatcher (which polls the server for work) read it. Run both, in this order, at least once in the key's last 60 days. Your working directory must be the top directory of the archive of the release that is installed.

```bash
helm upgrade cma-server kubernetes/server/chart --namespace cma-server -f cma-server-values.yaml --wait
kubectl -n cma rollout restart deployment/cma-dispatcher
```